**The support incident postmortem in Claude Cowork**

The support incident postmortem is a Claude Cowork use case for operations teams. Claude drafts the customer-facing incident review from the record of the war room, the channel where responders coordinated during the incident. The draft arrives with impact quantified and remediation owners assigned, so the team edits and sends it rather than starting from a blank page.

Two kinds of input feed the draft. The first is connectors, one for each tool Claude should use:

- **Slack** lets Claude read the war-room channel end to end and pull every status update, decision and timestamp.
- **Zendesk**, added as a custom connector, supplies every ticket opened during the impact window, in the customer's own words.
- **GitHub** is optional. It lists the deploys and merged changes from the 24 hours before the incident started.

You control permissions and access for these tools.

The second input is a working folder. Drag your customer-postmortem template, an export of the war room and the ticket CSV into one folder, then give Claude access to it in the Claude desktop app. For incident INC-4417, a folder named `Support / Incidents / INC-4417` might hold:

```
customer-postmortem-template.md
tickets-2026-04-24.csv
war-room-export.txt
```

Claude reads the template from this folder and writes its draft back there. Creating a project from the folder keeps the template attached.

Customer reviews are not the only document this method produces. Internal retros, status-page updates and SLA-credit summaries (SLA stands for service-level agreement) follow the same approach, and each of them can become a skill that the team runs the same way.